`anthropics/anthropic-sdk-csharp` is the GitHub repository of the Anthropic C# SDK, found at https://github.com/anthropics/anthropic-sdk-csharp. The SDK gives applications written in C# access to the Claude API. Its distribution channel is NuGet, where the package name is simply `Anthropic` and the listing is at https://www.nuget.org/packages/Anthropic. This command installs it:

```bash
dotnet add package Anthropic
```

The name `Anthropic` refers to the official SDK as of version 10+. Versions 3.X and below belonged to the community-built tryAGI SDK, which has moved to `tryAGI.Anthropic`.